Whether the goal is less wordy output or fewer needless stops in a long-running workflow, a prompt for Claude Fable 5 can stay short. One compact direction handles verbosity, and one compact direction handles the checkpoints at which the model pauses for a person. Naming every case is not required for most behaviors. The capability that makes this possible is the model's strong instruction following.